The `ultracode` setting in Claude Code v2.1.284 or later doesn't change the session's effort level. Ultracode, where Claude plans a workflow for each substantive task, runs at whichever level comes from `effortLevel`, `modelSettings`, and the other effort sources. An effort cap such as `maxEffortLevel` lowers that level without turning ultracode off. Earlier versions behaved differently: before v2.1.284, `ultracode: true` ran the session at `xhigh` effort, and a cap below `xhigh` kept ultracode off.